To learn which workspace an API key belongs to on version `2026-10-21` of the Anthropic Admin API, don't read the top-level `workspace_id`, which list, retrieve and update responses no longer include. The answer sits in `scope`. Workspace keys, Default Workspace keys among them, carry the actual ID at `scope.workspace_id`, while a key for all workspaces shows `scope: {"type": "organization"}` and lacks a `workspace_id`. Filtering the key list by `workspace_id` still works as it did.